For its halfway reports to Claude, a museum's digitization agent resends the entire scan log from the top, so the fifth report contains the first four.

These reports are progress updates in async tools on the Claude Messages API. An update is a later `tool_result` for an unfinished call that keeps `status: "running"`. Apart from the job ID, its `content` should hold only output that hasn't been sent yet, and it should say that the work is still running.

If an earlier update covered boxes 1 to 3, the next one looks like this:

```json
{
  "type": "tool_result",
  "tool_use_id": "toolu_01",
  "content": "Job 44: still running. Box 4 scanned. Box 5 has 2 unreadable pages.",
  "status": "running"
}
```

The agent therefore needs to remember, for each running call, how much of the log has already gone to Claude, and start each update from that point.